HTTP 529 shows up in the logs of a fitness studio's class-description writer, and the owner asks whether the app is sending too much and needs throttling. The app makes a few dozen calls a day, each asking for JSON in a fixed shape.

On the Claude API, 529 `overloaded_error` means the API is temporarily overloaded. It can occur when traffic is high across all users, so it doesn't by itself show that this app overstepped. An organization that hits its own rate limit gets a 429.

Since the app uses structured outputs, where a request includes a JSON output schema, a second meaning applies: a 529 can signal that the API can't compile that schema right now. The response to that is to retry later.

By default the SDK retries statuses of 500 and above up to two times, unless the `x-should-retry` header is `false`.